**Three systems, three different head counts**

At every month-end close, a controller at a regional logistics firm gets three answers to a simple question: how many people work here? HR's system gives one number, the approved budget gives another, and payroll expense in the books implies a third.

Claude Academy has a use case for this problem called "Reconcile headcount." It is a Finance workflow for Claude Cowork, listed at 10 minutes. Its goal is to get the HRIS (the human resources information system that holds the roster), the budget, and the general ledger (GL) agreeing on who is on the books. The controller connects the relevant tools, gives Claude a folder holding the roster export, headcount plan, and payroll register, and asks Claude to match the records by cost center and employee ID and list every difference.